During a long refactor, a mobile developer keeps being pulled back to her terminal to approve the same harmless requests from Claude Code. She already knows which ones she would accept and which she would refuse, and she wants a script to answer for her.

Claude Code's `PermissionRequest` hook does this. Hooks are user-defined handlers that Claude Code runs at specific lifecycle events, and this one allows or denies a permission request on behalf of the user. It returns its answer in the JSON object `hookSpecificOutput`, where `decision.behavior` is either `allow` or `deny`.

Two further options exist when the hook allows a request. It can modify the tool's input, by placing `updatedInput` inside the `decision` object. It can also apply permission rules, so that she isn't prompted again.